**Q: I'm in-house and a friend of mine is a law firm associate. If we both set up the litigation-legal plugin, how do our interviews differ?**

They follow separate paths. In the `cold-start-interview` skill of the litigation-legal plugin (anthropics/claude-for-legal), the role you pick decides how the practice profile, the CLAUDE.md file the interview writes, is structured.

Your in-house path is about managing litigation: a portfolio of matters, oversight of outside counsel, reserve methodology, and board/audit reporting.

Your friend's firm associate path is about case work. It covers matter context, the case theory and pivot fact, a seed brief in house style, and setup for eDiscovery and the privilege log. The skill describes associates as the people doing the underlying brief, deposition and discovery work.